**Other work keeps the session from going idle**

Picture an agent that has asked the client to look up an order while a second task of its own still has steps left. In a Claude Managed Agents session with async tools enabled at creation, that remaining work is enough to hold the status at `running`. The order lookup waits for its answer, yet no idle is promised for it. Code that listens only for the `session.status_idle` event on the stream, or for the `session.status_idled` webhook, might never learn that the lookup was requested.